Amara is a computer science student interning at a travel agency. She has fetched a support service object in the agency's Android app and now wonders what settings it needs before it can be shown to anyone.

The Android Contact Center examples in the partner-built Zoom plugin (anthropics/knowledge-work-plugins on GitHub) initialize every service the same way, with `service.init(ZoomCCItem(...))`. A `ZoomCCItem` is the object that carries three values: an identifier, an `sdkType` and a `serverType`. For chat it looks like this:

```kotlin
service.init(
    ZoomCCItem(
        entryId = chatEntryId,
        sdkType = ZoomCCIInterfaceType.CHAT,
        serverType = CCServerType.CCServerWWW
    )
)
```

The `sdkType` matches the service: `ZoomCCIInterfaceType.CHAT`, `ZoomCCIInterfaceType.VIDEO` or `ZoomCCIInterfaceType.SCHEDULED_CALLBACK`. The `serverType` is `CCServerType.CCServerWWW` in all three examples. The identifier is `entryId` for chat and video and `apiKey` for scheduled callback.